**I remember needing a beta header to get reasoning between tool calls. Is that still required for `claude-opus-5-6` on the Messages API?**

No. Interleaved thinking, meaning thinking that Claude does after one tool returns and before the next step, is on by default on the Messages API. It is part of adaptive thinking, so a request to Claude Opus 5.6 with adaptive thinking already includes it. This Python SDK parameter uses adaptive thinking and also makes the reasoning readable:

```python
thinking={"type": "adaptive", "display": "summarized"}
```

The header you remember, `interleaved-thinking-2025-05-14`, belongs to the older route. Claude Opus 4.5 and Claude Haiku 4.5 still depend on that route, since those two models interleave only with the deprecated extended thinking plus the beta.